Nadia builds a booking site for her family's kayak rental shop, and Claude Code writes most of it. She has no security training and worries that a hole could slip in that she would never spot. She wants something that watches the code as it is written.

The Semgrep plugin addresses this. Semgrep is a plugin for Claude Code, listed in the plugin marketplace on claude.com. It catches security vulnerabilities in real time as Claude writes code, and it guides Claude to write secure code from the start. That covers both halves of her worry: finding problems as they appear and steering the code before it is written.

Nadia installs the Semgrep plugin, then runs one command to configure Semgrep and authenticate her account:

```
/semgrep-plugin:setup_semgrep_plugin
```

From then on, the plugin works automatically.